# Configuration review: an Entra app for the Microsoft 365 connector

An administrator asked for a review of the Microsoft Entra application they registered so that Claude Desktop's Microsoft 365 connector would work in Claude for Government. These entries were in **Manage > Manifest**:

```text
web.redirectUris
  http://localhost
publicClient.redirectUris
  ms-appx-web://Microsoft.AAD.BrokerPlugin/APPLICATION_CLIENT_ID
  msauth.com.anthropic.claudefordesktop://auth
  msauth.com.anthropic.claudefordesktop.helper://auth
```

**Move `http://localhost`.** It was added as a **Web** redirect. All three required URIs belong under **Mobile and desktop applications** on the **Authentication** page, meaning the Windows, UWP, and Console card rather than the iOS/macOS card. When this is right, the manifest shows them under `publicClient.redirectUris` and not `web.redirectUris`.

**Replace the placeholder.** The text `APPLICATION_CLIENT_ID` was pasted literally. Put in the **Application (client) ID** shown on the application's **Overview** page.

**Remove the helper entry.** Claude Desktop makes no use of `msauth.com.anthropic.claudefordesktop.helper://auth`, so it should go.

**Leave the macOS URI alone.** The administrator noticed that the portal displays `msauth.com.anthropic.claudefordesktop://auth` in its own **iOS/macOS** section after saving. Entra may do this, and it is fine because that section is also a public-client platform.

**Confirm how the app was created.** The intended path is **App registrations** > **+ New registration** in the Microsoft Entra admin center, with **Redirect URI** left blank until after registration. **Supported account types** should be **Single tenant only - {your organization}**; older portal versions call the same option **Accounts in this organizational directory only (Single tenant)**.

The corrected list, with the real ID in the second entry:

```text
publicClient.redirectUris
  http://localhost
  ms-appx-web://Microsoft.AAD.BrokerPlugin/APPLICATION_CLIENT_ID
  msauth.com.anthropic.claudefordesktop://auth
```